**Does `ant beta:sessions connect --web` hand my API key to the browser?**

*If the page shows live session data, surely it calls the Claude API with my credentials.*

It doesn't. The `--web` flag makes the `ant` CLI serve the Console's viewer for a Managed Agents session from a local server on `127.0.0.1`, and that page communicates only with the local `ant` process. The API calls are made by `ant` itself, not by the page.

As a result, your credentials never leave the CLI and the browser is not given them. The local server behind the page keeps running until you stop it with Ctrl+C.